Dmitri's server for a community radio station already offers tools to Claude. Now he wants to expose show notes as browsable documents, ask a producer to confirm something partway through a tool call, and report progress on long jobs.

The `build-mcp-server` skill in Anthropic's `mcp-server-dev` plugin has a Model Context Protocol (MCP) reference file for each need:

- `references/resources-and-prompts.md` covers the two non-tool primitives. Resources expose docs, files or data as browsable context, and prompts are canned workflows that a user triggers by slash command.
- `references/elicitation.md` covers elicitation, which is spec-native user input mid-tool, with a capability check and fallback. The skill says host support is rolling out, so both should always accompany it.
- `references/server-capabilities.md` covers instructions, sampling, roots, logging, progress and cancellation.